**Our job auto-disables any customer whose user profile has an open restriction. A teammate says that's overkill when `expires_at` is filled in. Who's right?**

Your teammate. A restriction is a limit that Anthropic places on how it serves one end customer's Claude Platform user profile. When the restriction has an end date, you don't need to stop serving that customer. A restriction like that might cover only some models, and some of the customer's requests might still succeed while it's open.

To tell the cases apart, read the action in the profile's `enforcement_actions` list. Its `expires_at` field says when the action ends by itself, and it's `null` when there is no end date.